# Decision guide: should AI do this task?

In the 4D Framework, as Claude Academy's AI Fluency for Small Businesses course teaches it, Task Delegation is the choice of which work to hand to AI. The test is "should AI do this?" and not merely "can it?". Documented FAQs pass that test easily, whereas complaints and judgment calls remain human work.

The course's "Mapping automation opportunities" exercise puts the test to use. It runs in three parts: an audit of repetitive tasks comes first, sorting those tasks by AI-appropriateness comes second, and choosing one task to automate comes last. The table covers the sorting step.

| If the task involves | Category | Examples |
|---|---|---|
| Standardized responses, documented information or a clear repeatable process | AI can handle | Answering FAQs about hours, return policy or service offerings |
| Drafting, preparing or organizing that a person reviews before anything is sent | AI can assist, human decides | Drafting personalized follow-up emails, summarizing customer feedback |
| High-stakes decisions, emotionally sensitive situations or complex judgment | Human should handle | Resolving a complaint, negotiating a contract, handling a service failure |

Three messages arriving at a bicycle shop show how the categories divide. A customer who asks when the shop closes wants documented information, so AI can handle the reply. A personalized follow-up to someone who test-rode a bike is a task where AI drafts and the owner reviews before sending. A customer upset about a botched repair is reporting a service failure, and a human should handle that conversation.